Managing media through natural language means uploading it, browsing it and removing it, and three tool names correspond to those tasks. Uploading matches `initialize_media_upload`, browsing matches `list_media`, and removal matches `delete_media`. An AI assistant gets these tools, along with authenticated access to the user's Agility instances, from the Agility CMS MCP server listed in the Claude marketplace on claude.com.